**Troubleshooting Enterprise Frontier Safeguards setup on Claude Platform on AWS**

These entries cover problems that can appear in the Claude Console when you enable Enterprise Frontier Safeguards (EFS), which is in beta, for a workspace.

**The Enterprise Frontier Safeguards card shows Ineligible.** One cause is an existing workspace on **Legacy ZDR**, meaning that your organization has a Legacy Zero Data Retention arrangement. Create a new workspace and pick the card during creation. Leave traffic on the existing workspaces until you've checked the new setup. In other cases, the badge's tooltip explains the reason and the remedy.

**Anthropic refuses the save.** Look at the **Compliance API** toggle on the Compliance page. Enabling EFS also enables Access Transparency, the record of Anthropic personnel access to covered data, and Access Transparency can't turn on while the Compliance API is off. Once on, Access Transparency can't be turned off.

**The save fails, or Anthropic Human Review stays on.** Check **Safety Case and Transcript storage**, which sets where readable Transcripts and Safety Cases go. An empty value can cause either result. EFS requires a bucket in that setting regardless of any optional label.

**Some requests have no Transcript.** The Compliance API may have been off when they were sent. Turning it on afterward might not produce the missing Transcripts. Turn it on before sending traffic and keep it on.

**The bucket stopped working.** Tell your Anthropic account team as soon as you notice. Anthropic can't write to the bucket during the failure, and about 1 day after the data was sent, it deletes whatever it hasn't recovered.